Deploying Claude Code managed settings to a device for the first time can replace Claude Desktop's policy, sandbox included, if one key is missing. That key is `parentSettingsBehavior`. This example for Claude Desktop on 3P (1.44121.1 or later) sets it to `"merge"` while giving the Claude Code engine a proxy and a bypass list:

```json
{
  "env": {
    "HTTPS_PROXY": "http://proxy.example.com:8080",
    "NO_PROXY": "localhost,127.0.0.1,::1,.example.corp"
  },
  "parentSettingsBehavior": "merge"
}
```

Where a device already has managed settings, add the proxy variables and don't touch that key. The file form of these settings is `managed-settings.json`.